**Q: I saw $0.625 versus $0.05 quoted for fallback credit. Can I plug those into our cost forecast?**

Only as an illustration. Those figures describe one worked example of fallback credit, the beta Messages API feature (`fallback-credit-2026-07-01`) for cheaper retries after a refusal. The example assumes 100,000 cached tokens and a fallback model whose input price is $5 USD per million tokens:

- Retry without the token: caching those tokens again costs $0.625 USD.
- Retry with the token: the same tokens cost $0.05 USD.

The read price behind the $0.05 belongs to that example alone. Cache read pricing differs by model, so forecast with your fallback model's own prices. Also count the refusal and the retry's other tokens, which are billed as usual.